**Q: I'm a lawyer and honestly terrible at writing prompts. How does Harvey's Workflows product handle that?**

Workflows, a product from the legal AI company Harvey, turns complex legal tasks into what Harvey describes as "end-to-end, interactive journeys." Instead of wrestling with natural-language prompts, you engage with a Harvey agent that guides the process. The agent proactively asks for input, asks follow-up questions, handles the heavy lifting behind the scenes, and surfaces intermediate work product for you to review. Harvey customers can select Claude models in Workflows. Anthropic's case study on Harvey describes the product as particularly well suited to Claude's instruction-following capabilities and as ripe for customization.